**Decision guide: is a machine on the morning-plant-pulse lockout list?**

The morning-plant-pulse skill of the Claude for Manufacturing plugin opens every page and reply with its lockout information, worded as in the `safety:` lines that its engine, `pulse_compute.py`, prints. The `lockout` key of the engine's `pulse_model.json` holds `assets` and `down` (machines to lock out), `cannot_tell` (a downtime or maintenance export is missing, unreadable, empty or may not be last night's) and `always` (the standing lockout line). The list draws on every downtime, maintenance and output file, while the figures use a single file per kind of export, the newest for maintenance.

**Does a record put the machine on?**
- A stop, maintenance order or diagnosis record says it seized: yes.
- An order or diagnosis says "crash" or "locked up": yes.
- An open repair order, an open stop or a stop of an hour or more says "crash", "locked up", "jam", "stuck", "froze" or "locked": yes.
- In columns naming a line, cell, site, customer or product, and in bare part numbers, only "seized" is searched for.

**Does it come off?**
- It reported good output two or more days later: yes.
- It has no output rows: after 7 days, or 30 while another record shows it down, unless the stop or order remains open.
- The newest export has an open repair order or open stop saying "seized": it stays on.
- A diagnosis never removes it.

**Is the date in doubt?**
- A closed record with an unreadable date lists the machine if it is down, or if its output has stopped while other machines run. Otherwise the machine is named in `cannot_tell`.
- A date like 12/4/2026 is read as the later of 4 December and 12 April that is no later than tomorrow.